A Claude Tag transcript, the record Anthropic stores of a session's work in Slack, keeps content that is later edited or deleted in Slack. When someone edits a message Claude read, Claude receives the edit as a note, and the transcript keeps both the earlier and the edited text. When someone deletes a reply in a thread, nothing is removed and Claude isn't notified. When someone deletes a file they attached, the copy Claude took stays with the session. Claude keeps responding in all three cases.